To retire an internal IT helpdesk agent, an administrator plans to run `helm uninstall` on both charts and call it finished. The agent runs on self-hosted Claude Managed Agents on Kubernetes, Argo CD manages the deployment, and the storage class has the reclaim policy `Retain`.

The order needs changing. The dispatcher creates sandboxes for sessions, and `helm uninstall` doesn't stop those sandboxes. They would also lose their network access. So the sandboxes get deleted first and the charts second.

Two details of this setup add work. Argo CD's automated sync, like that of any similar tool managing the deployment, should be turned off permanently. And under `Retain`, deleting a volume leaves the disk behind it in place, so those disks stay until the administrator deletes them separately.